**How to place Claude's security tools across a development cycle**

These steps arrange tools from Anthropic's cybersecurity solutions page in the order a team might meet them. The descriptions of behavior are Anthropic's.

1. **Build threat context first.** Claude derives a threat model from the team's codebase and its past vulnerabilities, which gives scanning and response a map to work from. It then enriches raw indicators with infrastructure links, attribution and ATT&CK mapping, so analysts begin with context. The open-source tools here are the Threat Model skill and the Threat Intel Enrichment agent.

2. **Check code while it is written.** The page lists Security guidance in Claude Code and Code Review in Claude Code for security review across the development loop. At the first stage, Claude checks its own edits as it writes and fixes issues in the same session.

3. **Automate pull request review.** Use the Code Review skill to set up automated reviews in the CI/CD workflow. They look for logic errors, security vulnerabilities and regressions across the full codebase.

4. **Read the findings inline.** Specialized agents re-examine each pull request against the codebase and post verified findings inline. They do not block the team's review gates.

5. **Patch at the root.** Anthropic observes that findings now arrive faster than teams can fix them. Through Claude Security or the open-source Patching skill, Claude follows each finding to its root cause, finds sibling call sites that share the flaw, and writes a minimal diff plus a regression test.

6. **Review the patch.** The diff and its test are written for the team to review.